**Slowing down before a Zoom rate limit is hit**

A client can ease off the Zoom API while it still has quota, instead of waiting to be rejected. Zoom responses carry `X-RateLimit-Remaining` (requests left), `X-RateLimit-Limit` (the maximum in the current window) and `X-RateLimit-Category` (such as Light or Heavy). Comparing the first two shows when under a tenth of the quota remains:

```javascript
if (remaining < limit * 0.1) {
```

The partner-built Zoom plugin in the anthropics/knowledge-work-plugins repository puts this check in a function called `throttledRequest(url, options)`. Its rest-api skill's rate-limiting guide names the approach Strategy 2, "Proactive Throttling".